**Connecting cloud recording to session callbacks in the Zoom Video SDK for Windows**

To control cloud recording from session callbacks, the object that receives those callbacks needs access to the recording logic. The Zoom plugin in anthropics/knowledge-work-plugins, a partner-built plugin, solves this in its Windows example by holding a pointer to its `RecordingManager` wrapper as a class member. That wrapper is built in the constructor from the `IZoomVideoSDK*` passed in:

```cpp
MyDelegate(IZoomVideoSDK* sdk) {
    m_recordingManager = new RecordingManager(sdk);
}
```

The class that does this wiring is declared as `MyDelegate : public IZoomVideoSDKDelegate`.